Why is a tool call in a Claude Managed Agents (beta) session not moving forward? One possibility is that it is held for the client's verdict, and it will not resume before that verdict is sent. Two situations lead there: the permission policy is `always_ask`, or the policy is `auto` and it ended with no determination. A TypeScript event loop recognizes the hold by reading the tool-use event, where the `evaluated_permission` field has the value `"ask"`.